A manifest may offer a ready-made aggregate score, and copying it into a report is tempting. When iterating on a Claude-powered app against a fixed eval through `/claude-api hillclimb`, that field is not taken on trust. The figure to report is calculated again by whoever runs the climb, as a routine step, from the raw per-case results. Those per-instance values live in `results.jsonl`.